When one colleague corrects Claude in a channel and that correction is saved, it becomes part of a set of notes describing how the channel works. The same happens with the saved corrections of every other person in the channel. These notes are kept by Claude Tag, the product that a team writes to in its channels and threads like a teammate.